Two teams at a logistics company each wrote a plugin for their internal agent, and both included a skill called `greet`. Priya, who assembles the agent, worried that loading both would make one overwrite the other, and she was about to ask one team to rename theirs.

No renaming is needed. A plugin is a directory of custom functionality (skills, agents, hooks, MCP servers) that the Claude Agent SDK loads into a session. The SDK automatically namespaces every plugin skill with the name of the plugin it came from, to prevent this kind of conflict. A `greet` skill inside a plugin named `my-plugin` becomes `my-plugin:greet`, and a `greet` skill in a plugin named `warehouse` becomes `warehouse:greet`. Priya can load both plugins and confirm the prefixed names in the `skills` list of the session's init message.